Home brewers use a small web app to scale a recipe and adjust for boil-off, which takes several steps of arithmetic. The app gives Claude Sonnet 5.5 no tools and sets `thinking: {"type": "between_tools"}`. Some answers are wrong, and adding this system prompt line changed nothing:

```text
Think the problem through before you answer.
```

The setting explains both symptoms. In a request without tools, `between_tools` means Claude Sonnet 5.5 answers without thinking first. Accuracy on tasks that need a few steps of working out is lower, and the line has no effect there.

The app should send these requests with adaptive thinking, under which the model can think before it answers. That advice covers reasoning tasks without tools, including ones that return JSON. With adaptive thinking, the same line at the end of the system prompt makes the model think first more often.